**Q: We'd be running Cowork through a third-party platform. I figured Anthropic's rollout material wouldn't cover that case. Am I on my own?**

You're not. Claude Cowork on third-party platforms has a dedicated guide, titled "Cowork on third-party platforms." Security for that arrangement is treated in a second document, the "Claude Cowork Security Overview (Third-party platforms)." These are two distinct guides, so read the first for Cowork on those platforms in general and the second for the security overview. Claude Academy's "Set up and govern Cowork" page links to both in its reference list.